Checking Claude's answers about a PDF against the document itself is the purpose of a connector whose tagline reads "the verification layer for answers from your PDFs." That connector is CiteLLM, and the tagline is its own description of its role. Users find CiteLLM in the Claude marketplace on claude.com and can add it to Claude from that listing.